**What the generated AWS evaluation dataset contains**

The evaluation dataset that Claude generates in the Claude Academy course "Claude with Amazon Bedrock" is made of realistic AWS tasks, used as test inputs for a prompt that writes AWS-specific code. The course gives three examples of such tasks: extracting account IDs from ARNs, writing JSON schemas for EC2 configurations, and creating regex patterns for S3 bucket names. They came from a generation prompt that asked for tasks requiring Python, JSON, or Regex solutions.